A talent operations analyst has just joined a construction company and wants to understand how hiring is set up before he looks at any individual applicant. His questions are about the company's questionnaires and templates, its hiring pipeline, and the details of a site foreman role.

For this, the Breezy HR MCP plugin, which connects Claude directly to a Breezy Hire instance, offers six tools that retrieve company, pipeline and position data:

- `get_company`
- `get_company_questionnaire`
- `get_company_template`
- `get_pipeline`
- `get_position`
- `get_position_custom_attributes`

Three of them begin with `get_company`, one is `get_pipeline`, and two begin with `get_position`. Judging by the names, the questionnaire and template questions match `get_company_questionnaire` and `get_company_template`, the pipeline question matches `get_pipeline`, and the foreman role matches `get_position` and `get_position_custom_attributes`. He can pose these questions to Claude in natural language.